**I'm rewriting the paging and bucketing helper we used for Claude Enterprise `cost_report`. What can I leave alone?**

Keep your cursor handling and throttling: the cursor rules and the organization-level rate limit are the same in the Usage and Cost Analytics API (beta).

Two parameters need attention. `bucket_width` is renamed `time_bucket_width` and takes the same values, but it's optional. The legacy `usage_report` and `cost_report` defaulted to `1d`; on `/analytics/usage` and `/analytics/cost`, omitting it gives whole-range totals, so pass `time_bucket_width=1d` (and the `ending_at` it requires) for daily rows. `limit` also changes meaning. It used to count time buckets and now counts rows, so any logic that equates page size with a number of days must go.